**Three choices when moving Claude tracing to production**

Taking Claude's beta OpenTelemetry tracing to production raises three questions. How do SDK spans leave your services? Route them through an OpenTelemetry Collector, which keeps vendor credentials out of application code, and use `BatchSpanProcessor` rather than `SimpleSpanProcessor`. How much content do SDK spans carry? Unless and until your data policy says otherwise, leave `content_mode` at `metadata_only`. How do server-side spans from the Claude API reach each backend? Add one telemetry destination for it in the Console; this part is Claude API only, and its content mode is set independently of the SDK's.